**Comparison: Composite Ranking and the Flat-Score Ladder**

Anthropic's Small Business plugin includes a lead-triage skill that can order HubSpot leads in two ways. The usual way ranks them by a 0–100 composite score. The fallback, used when scores come out flat (top and bottom composites less than 10 points apart), is a ladder of six CRM fields considered in a fixed sequence.

**Inputs.** The composite is built from points for signals such as engagement, company fit and urgency. The ladder awards no points. It starts with `hs_lead_status`, placing `NEW` ahead of `IN_PROGRESS` and both ahead of an empty value. Second come leads with `hs_is_unworked` = `true`. Third is `hs_buying_role`, which favors `DECISION_MAKER`, then `CHAMPION`, then everyone else. The fourth step looks in `jobtitle` for the seniority words VP, Director, Head, Chief, Owner and Manager. The fifth prefers `num_associated_deals` ≥ 1, and the sixth sorts on `createdate`.

**Lead age.** Both methods read `createdate`, with different results. In the composite's urgency dimension, a lead 7–21 days old sits in the prime follow-up window and earns +10, a lead under 7 days old earns +5, and a lead over 60 days old loses 5. On the ladder, the newest lead simply goes first. A 10-day-old lead thus outscores a 3-day-old lead on age in the composite, while the ladder's last step puts the 3-day-old lead ahead.

**Display.** Ladder output must never look like a score. The skill tells Claude to label it "ordered by CRM signal" and to drop the numeric score column entirely, because numbers there would suggest to the owner a precision that does not exist.